A data analyst at a nonprofit is designing a table to record each Slack workspace connected to Claude Tag. He needs column names before he writes any loading code.

The example response of Get Slack Workspace, a beta Claude API endpoint at `GET /v1/organizations/claude_tag/slack_workspaces/{id}`, shows seven top-level fields: `id`, `created_at`, `settings`, `slack`, `sources`, `type` and `updated_at`. The `slack` field is an object containing `workspace_id`, and `type` has the value `"slack_workspace"`. With `settings` and `sources` omitted, the example looks like this:

```json
{
  "id": "id",
  "created_at": "2019-12-27T18:11:19.117Z",
  "slack": { "workspace_id": "workspace_id" },
  "type": "slack_workspace",
  "updated_at": "2019-12-27T18:11:19.117Z"
}
```

Because `settings` and `sources` are nested objects, he can flatten them into several columns or store them whole.